**What a module reload does to a mod's redraw timer**

Editing a Claude Code mod's module during development reloads it, and a scheduled redraw carries on afterward through a different timer. The earlier timer is stopped once the reload has happened, and the reloaded module begins one of its own. This applies to a `$.clock.every` timer started in the mod's `session.start` hook, such as this JavaScript line that redraws the mod's panes each second:

```javascript
$.clock.every(1000, () => $.ui.invalidate('ui.render'))
```